**`origin: customer_step` in `quote-build`**

`customer_step` is the value of `origin` that the claude-for-manufacturing plugin's geometry estimate uses for geometry taken from a customer's STEP file. It does not block `quote-build`, the skill that consumes the estimate at the hours step. The line proceeds after Gate 3, the point where the estimator rules on the estimate. A caveat travels with it: the internal sheet says that the STEP import, or the text read of it, is unverified.